Porting a setup routine from a cURL snippet to C#, a developer at a vending-machine operator finds that the snake_case names from the JSON body don't match the SDK. A sister team will repeat the port in Java.

The routine creates a `wag` credential for workload authorization grants (WAG), a beta feature of Claude Managed Agents, available by request, that lets an agent call an MCP server as itself. Four SDKs rename its fields:

| API field | Java | PHP | C# | Go |
|---|---|---|---|---|
| `mcp_server_url` | `mcpServerUrl` | `mcpServerURL` | `McpServerUrl` | `MCPServerURL` |
| `scope` | `scope` | `scope` | `Scope` | `Scope` |
| `aud_tenant` | `audTenant` | `audTenant` | `AudTenant` | `AudTenant` |

The server URL field differs in all four languages, only by capitalization. In C# the developer writes `McpServerUrl`, `Scope`, and `AudTenant`, while the Java team writes `mcpServerUrl`, `scope`, and `audTenant`.